The head of human resources at a furniture manufacturer is told to copy a successful AI trial from the purchasing team into every department, and to add a mandatory course so that everyone is marked as trained. He doubts this will be enough.

His doubt matches the argument in Step 3, "Scale impact," of Anthropic's Enterprise AI Transformation Guide. The guide says scaling success "demands more than replicating what worked." In its view, scaling requires building real capability across every level of the organization.

The guide also asks leaders to change how they think about training. It should be treated as a strategic opportunity to upskill the workforce for an AI-augmented future and not as checkbox compliance. Following that advice, he would plan learning for each level of the company and aim it at new skills, with attendance records being secondary.